**How `0.1.24` becomes `0.1.25`**

In an automatic release of the Claude Agent SDK for Python, the next version is computed by reading the SDK version in `_version.py` and raising its patch number, so `0.1.24` would turn into `0.1.25`. That step follows two checks, one on the message of the triggering commit and one that `_cli_version.py` was modified. A call to `build-and-publish.yml` comes last. The sequence begins via `workflow_run` once the `Test` workflow succeeds on the CLI-bump push, and the workflow that performs it is `auto-release.yml`.